**Q: Got a 200 and a `totalCount` back from my TRES export query. File's ready?**

That response doesn't tell you. A TRES Finance export generates asynchronously in the background, so an HTTP 200 with `totalCount` confirms only that the query ran. The `tres-report-create` skill in the TRES Finance plugin for Claude Code warns that it proves neither that a report was created nor that the file is ready.

Two separate checks follow. The skill first verifies that a report row exists by polling for the exact `exportName`, the unique name given to the export. It then polls the report query until the status is `DONE`, and only after that returns the presigned download `link`.